The Kpler plugin, listed in the Claude marketplace, is an MCP connector that gives Claude read-only access to Kpler's maritime and commodities intelligence. Every operation that the connector offers is read-only. Claude can retrieve Kpler information through it, but the connector cannot modify any data held in Kpler's systems.